Rendered floor plans take up a lot of space, so an architect's in-house developer mounted a large disk at `/data`. She wants everything the drafting agent produces to land on that disk, and at present her startup script begins with a `cd` to get that effect.

The `cd` works because the `ant` CLI worker for self-hosted Claude Managed Agents (beta) defaults to `.`, the current directory. The explicit setting is `--workdir`, the directory where the worker downloads the agent's skills and where tools read and write files. That directory must exist before the worker starts, so she creates it first:

```bash
mkdir -p /data/drafting
ant beta:worker poll --workdir /data/drafting
```

Skills then download to `/data/drafting/skills/<name>/`. When the working directory is something other than `/workspace`, update the agent's system prompt so Claude can locate the skill files.